Someone building a fitness-coaching bot wants a quick test that it can recall a name given two messages ago. Their first idea is to glue the whole transcript into one long string.

The Claude Messages API has a structure for this: an array of turns, each with a `role` and `content`. Because the API is stateless, that array carries the full history on every request. In the TypeScript SDK it is typed as `Anthropic.MessageParam[]`:

```typescript
const messages: Anthropic.MessageParam[] = [
  { role: "user", content: "My name is Alice." },
  { role: "assistant", content: "Hello Alice! Nice to meet you." },
  { role: "user", content: "What's my name?" },
];

const response = await client.messages.create({
  model: "claude-opus-5-6",
  max_tokens: 16000,
  messages,
});
```

The first two entries are the earlier exchange and the third is the new question. The name is available to `claude-opus-5-6` because the request itself includes it.